Automating the whole digital customer acquisition process is the purpose of an AI platform that has Claude as its central orchestrator. The company behind that platform is Advolve, an AI-native business that sells to other businesses under a Service-as-a-Software model. Anthropic's customer story classifies Advolve as a small company and names the Claude Platform as the Anthropic product it builds on.